**Q: I lead a small team. Am I right that Anthropic's Engineering plugin can review a pull request against both its ticket and our own style guide, provided the right tools are connected?**

Yes, and each check relies on a different connector. With a project tracker connected (placeholder `~~project tracker`), the code-review skill in the Engineering plugin of anthropics/knowledge-work-plugins links its findings to related tickets and verifies that the PR addresses the stated requirements. With a knowledge base connected (placeholder `~~knowledge base`), it checks the changes against team coding standards and style guides. Getting both of the checks you describe therefore means connecting both a project tracker and a knowledge base.